**What lets someone open the Claude Console from AWS?**

For Claude Platform on AWS, the IAM action is `aws-external-anthropic:AssumeConsole`. A principal holding it can open the Claude Console for its organization through the AWS Console federation flow, signing in from the Claude Platform on AWS service page in the AWS Console.

Two details affect how you write the policy. `AssumeConsole` has no API route behind it, so you won't find it by looking up an endpoint. It also doesn't bind to a workspace ARN, so the statement that grants it must use `Resource: "*"` rather than an ARN ending in `workspace/{workspace-id}`.